**Ranking of managed settings sources in Claude Code**

Managed settings sources in Claude Code are ranked. By default, Claude Code takes most keys from a single source, chosen in this order: server-managed settings, then MDM policies, then the managed settings file (`managed-settings.json`). A session can run without the organization's server-managed settings, so an administrator should put the plugin keys, such as `extraKnownMarketplaces` and `enabledPlugins`, into each source that the organization deploys.